**Q: We've moved to Claude Platform on AWS. I figured my old curl command for listing files would work as is, bearer token and all. What has to change?**

Both the host and the authentication change. On Claude Platform on AWS, List Files from the beta Files API is called at a regional `aws-external-anthropic` host, and curl signs the request with AWS SigV4 using your AWS credentials:

```bash
curl https://aws-external-anthropic.$AWS_REGION.api.aws/v1/files \
    -H 'anthropic-version: 2026-10-21' \
    --aws-sigv4 "aws:amz:$AWS_REGION:aws-external-anthropic" \
    --user "$AWS_ACCESS_KEY_ID:$AWS_SECRET_ACCESS_KEY" \
    -H "x-amz-security-token: $AWS_SESSION_TOKEN" \
    -H "anthropic-workspace-id: $ANTHROPIC_AWS_WORKSPACE_ID"
```

`$AWS_REGION` appears in both the URL and the signing string. The access key ID and secret go in `--user`, the session token goes in `x-amz-security-token`, and the workspace is named in the `anthropic-workspace-id` header. The path stays `/v1/files`.